**I'm new to contributor agreements. Suppose I found something useful that another person wrote. Does the Claude for Financial Advisors agreement rule out sending that in, since it isn't mine?**

It doesn't rule it out, but the work takes a different route. Section 7 (Third-Party Work) of the Claude for Financial Advisors Individual Contributor License Agreement v2.2 lets you submit work that is not your original creation to Anthropic, PBC separately from any Contribution, the agreement's term for original work you submit. You must identify the complete details of where the work came from, and of any license or other restriction you are personally aware of. Related patents, trademarks, and license agreements are named as examples of such restrictions, and the list is not exhaustive. The work also has to be conspicuously marked as a third-party submission.